**Q: If I ask build-agent in Anthropic's Small Business plugin for a "chase unpaid invoices" skill, it should point me to an existing one first, correct?**

Correct. The build-agent skill's gotchas file uses that very request as its example of building a skill that already exists. It is close to the shipped `invoice-chase` skill, so Claude should offer to check that one first:

```
This is close to what `invoice-chase` already does. Want me to check whether
it covers your case before we build something new?
```

Three reasons are given. A duplicate clutters the plugin's router, which picks a skill from your plain-English request. It competes for triggers with the shipped skill. And it will be maintained by nobody.